**Does `/feature-dev` automatically fix everything its reviewers find?**

It doesn't; that decision goes to you. In Phase 6, Quality Review, the Feature Development Plugin's `/feature-dev` command has Claude launch 3 code-reviewer agents in parallel. One looks at simplicity/DRY/elegance, another at bugs/functional correctness, and the third at project conventions/abstractions. Claude is told to consolidate their findings and pick out the highest-severity issues that it recommends fixing. It should then present the findings, ask whether you want to fix now, fix later or proceed as-is, and address the issues according to your decision.